**Unable to edit a file or attach a non-image in WSL**

Two limits can surface when Claude Code Desktop on Windows runs a session inside a WSL 2 distribution. A user who can read a file but not change it directly has a view-only file pane, and the way forward is to have Claude make the edit. A user who can attach nothing but images will see the sign of it in the **+** menu, where **Add files or photos** has been replaced by **Add image**.